Not every file in the Zoom plugin's Team Chat skill has the same standing. The preflight runbook, `skills/team-chat/RUNBOOK.md` in anthropics/knowledge-work-plugins, calls itself an operational convention that is recommended but not a required skill file. The role of standard agent-skill entrypoint, along with that of navigation convention for larger skill documentation, goes to `SKILL.md`.